Four Android problems get short troubleshooting guidance for developers working with Zoom's virtual agent: bridge callbacks that never fire, links opening in the wrong context, reliance on the deprecated `openURL` path, and campaigns that run on web yet fail on mobile. That guidance is collected in "Android Common Issues", a file under the virtual-agent skill of the Zoom plugin. The plugin is partner-built and is published in the `anthropics/knowledge-work-plugins` repository on GitHub.